**`load_args_invalid` with my args file. And can I pair it with a scenario?**

*MCP Inspector CLI, `--load-args-file`. It exits 1.*

Two problems with the file cause that exit: the file can't be read, or one of its lines isn't a JSON object. `--load-args-file` expects NDJSON, meaning one object per line, so a line holding a bare string or an array fails. A valid file looks like this:

```json
{"query":"mcp"}
{"query":"inspector"}
```

The same exit code and error also come from a `{{rand:…}}` placeholder with reversed or out-of-range bounds.

As for the pairing, no. `--load-args-file` can't be combined with `--load-scenario`, the option that runs a weighted mix of calls, because scenario steps carry their own `args`.